Aleph, the Claude Marketplace plugin with the tagline "Ask, analyze, act on FP&A data," works in two places: Claude and Claude for Excel. FP&A means financial planning and analysis. The listing states this in one line, "Works in Claude and Claude for Excel," at the end of its description of how Aleph connects Claude to live finance data.